# Code review: a PowerShell `PreToolUse` hook for Claude Code

The submission is `.claude/hooks/block-rm.ps1`, a Windows script for Claude Code's `PreToolUse` event, which fires before a tool call executes. Its first draft began like this:

```powershell
$callInput = [Console]::In.ReadToEnd() | ConvertFrom-Json
$command = $callInput.tool_input.command
```

**Comment 1: handle unreadable input.** The draft prints no decision for that case. A guard script should deny the call when it can't read what it was given:

```powershell
$callInput = $null
try { $callInput = [Console]::In.ReadToEnd() | ConvertFrom-Json -ErrorAction Stop } catch {}
if ($null -eq $callInput) {
  '{"hookSpecificOutput": {"hookEventName": "PreToolUse", "permissionDecision": "deny", "permissionDecisionReason": "Hook could not read its input"}}'
  exit 0
}
```

The Bash counterpart, `block-rm.sh`, denies with the same reason when `jq` fails to read its input. There, a merely missing command becomes an empty string and yields no decision.

**Comment 2: the match branch is right.**

```powershell
$command = $callInput.tool_input.command

if ($command -match 'rm -rf|Remove-Item.*-Recurse') {
  @{
    hookSpecificOutput = @{
      hookEventName = "PreToolUse"
      permissionDecision = "deny"
      permissionDecisionReason = "Destructive command blocked by hook"
    }
  } | ConvertTo-Json
} else {
  exit 0  # approved
}
```

Piping the hashtable to `ConvertTo-Json` puts the decision on stdout. Claude Code parses it, stops the tool call, and passes the `permissionDecisionReason` text to Claude.

**Comment 3: correct the `# approved` comment.** Exiting 0 without output approves nothing. It reports no decision, and the call continues through Claude Code's normal permission flow. Change the line to `exit 0  # no decision; normal permission flow applies`.